`OTEL_LOG_TOOL_DETAILS=1` exposes names that Claude Code's OpenTelemetry export otherwise hides. `user_prompt` events gain the verbatim `command_name` for custom, plugin and MCP commands. The cost and token counters, together with the `api_request`, `api_error` and `api_refusal` events, carry agent, skill, plugin, and MCP server and tool names. In traces, the `claude_code.tool` span carries attributes derived from the tool's input, such as `file_path`, and under detailed beta tracing it also has a `tool_input` attribute.